An enterprise seller has twelve people from a trade show plus a broad group of high-intent leads, and she wants both handled in one go. Under the Common Room plugin's contact-actions skill, a run takes exactly one kind of audience. The first kind is 1–50 named contacts, whose contact IDs Claude finds with `commonroom_list_objects`; anyone not yet in Common Room must first be saved with `commonroom_create_object`. The second is a segment, filter or signal of up to 1,000 contacts, built as a contact filter. Claude checks that filter's field names and values with `commonroom_get_catalog` and never guesses them. Her twelve names fit the first kind and the high-intent group fits the second. Champions who changed jobs come from the moves a seller approved in the plugin's watchlist skill, and they are passed as named contacts.